**Mixed files from a print shop's customers**

A 3D-printing shop's script sends order attachments to the Claude API through Anthropic's `ant` CLI. Some are scanned drawings and some are plain notes, and the developer has begun writing a shell function to sort and encode them.

Much of that work is built in. In a stdin body or structured flag value, a quoted string starting with `@` is replaced by the file it names, and a binary file is base64-encoded automatically. A reference such as `data: "@./drawing.pdf"` therefore needs no preparation.

Where the script should fix the encoding itself, two prefixes force it. `@file://` inlines the file as text, and `@data://` inlines it as base64. The developer can keep the bare `@` for ordinary cases and use a prefix wherever the request field requires one particular form.